Priya runs procurement for a small chain of bakeries, and before she adds any negotiation helper to Claude she wants to know who built it and whether that person's identity has been checked. The tool she is looking at is What If the Tactician Built This, a plugin listed in the Claude marketplace on claude.com.

Its listing answers both questions. The plugin is made by Lex from SigmaStudioz, and its developer tier is Verified. The marketplace defines that tier this way: "Verified plugins come from developers whose identity Anthropic has verified." The label therefore tells Priya that Anthropic has confirmed who the developer is. The listing also has a "Learn more" link about the tier and an "Add to Claude" button, which opens in a new tab.